**Q: We haven't decided between Azure and Anthropic hosting in Microsoft Foundry. Which Claude models keep both doors open?**

Choose from these eight, each available as Hosted on Azure and as Hosted on Anthropic. Default deployment names are in parentheses.

- **Opus:** Claude Opus 5.5 (`claude-opus-5-5`), Claude Opus 5 (`claude-opus-5`), Claude Opus 4.8 (`claude-opus-4-8`)
- **Sonnet:** Claude Sonnet 5.6 (`claude-sonnet-5-6`), Claude Sonnet 5.5 (`claude-sonnet-5-5`), Claude Sonnet 5 (`claude-sonnet-5`)
- **Haiku:** Claude Haiku 5.5 (`claude-haiku-5-5`), Claude Haiku 4.5 (`claude-haiku-4-5`)

Version numbers can mislead: Sonnet 5.6 has both options, but Claude Opus 5.6 is hosted on Anthropic only. To switch hosting later, create a new deployment of the model's other hosting version, pass the new deployment name in `model`, and delete the old deployment once traffic has moved.